A long number such as "1759178010641129" in the version position of a Claude API skills URL is a Unix epoch timestamp that identifies a skill version. The Get Skill Version endpoint uses timestamps in place of version IDs on one condition: the request carries the `skills-2025-10-02` beta header. Without that header, the `version` part of `GET /v1/skills/{skill_id}/versions/{version}` takes a version ID or the literal `latest`.